A customer who wants to remove their single S3 destination for Zoom Video SDK recordings cannot do so right away, because a second location must exist before the sole one can be deleted. Adding more locations is allowed, with one serving as the default and the ellipsis menu used to change which one that is. These rules govern storage locations in BYOS, Zoom's Bring Your Own Storage feature, according to the Zoom plugin for Claude.